**Does the Zoom plugin's Android Video SDK skill give me the normal Zoom meeting screen inside my app?**

No. The Android Video SDK platform skill is meant for building a fully custom Android video session UI, and it states plainly that this is not the Zoom Meeting UI. With the Video SDK, you design the session screens yourself and connect them to what the SDK reports. The skill ships inside the Zoom plugin, a partner-built Claude plugin in Anthropic's knowledge-work-plugins GitHub repository that helps plan, build and debug Zoom integrations. If the standard Zoom meeting interface is what you want in your Android app, this particular skill is aimed at a different job.